# Catching batch problems by stage: before, at, and after submission

Problems with the Message Batches API, which processes groups of Messages requests asynchronously, can be handled at three points. Consider a job that grades thousands of evaluation test cases.

## Before submission

Send a single request of the intended shape to the Messages API as a dry run, which helps avoid validation errors. Check also that every request names a model that the Message Batches API supports.

Then compare the request against the short list of things batches do not accept. Nearly all Messages API features carry over, most beta features among them, but these do not:

- `stream`
- `speed`
- `fallbacks`
- `server_timeout_minutes`
- `max_tokens: 0`
- async tools

## At submission

Measure the payload. A total request size above 256 MB might produce a 413 `request_too_large` error. If the test cases are large, spread them over multiple batches, which is more manageable for very large datasets anyway.

## After processing

Monitor the processing status regularly. Once results are retrieved, read the `result` field on each one:

| Value | What to do |
| --- | --- |
| `succeeded` | Store the grade |
| `errored` | Read the additional error information that comes with it |
| `canceled` | Decide whether the test case still needs to run |
| `expired` | Consider submitting the test case again |

One bad test case does not spoil the run, because the failure of a request has no effect on the processing of the others. The grader should keep the successful results and apply retry logic to the requests that failed.